Nadia, a consultant helping a university's admissions office with Zoom Contact Center, hears two complaints. The staff app does not react when an agent moves to another conversation or finishes one, and applicants on phones cannot rejoin.

Both appear in the fast decision tree of the Contact Center runbook, part of the Zoom plugin in Anthropic's knowledge-work-plugins repository.

For events that do not fire on switch or end, the tree points to listeners that were not attached early enough or were removed incorrectly. Nadia checks when the app subscribes to `onEngagementContextChange` and `onEngagementStatusChange`, and looks for code that removes those listeners at the wrong time.

For a rejoin that fails on mobile, the tree points to a mismatch in the deep-link or scheme configuration. She goes through those settings for the mobile app to find where they disagree.